**Claude joins in on its own in our busy Slack channel. What are my options for how chatty it is?**

Claude Tag's `reply_mode` setting, accepted by the beta Claude API endpoint `POST /v1/organizations/claude_tag/slack_channels`, has four types. Under `automatic`, Claude reads along, joins in when it can help, and pauses on its own in quiet or busy channels. Under `mention_only`, it replies only when @-mentioned. `always_awake` is like `automatic` except that Claude never pauses on its own, and it is available where it is enabled for the channel. `thread` gives every new top-level message its own reply in a thread; it is available where enabled for the channel, and only once Claude has been used there. For fewer interjections, send this in `settings`:

```json
{ "reply_mode": { "type": "mention_only" } }
```